Claude Code 2.0.67, released December 12, 2025, made four changes. Thinking mode became enabled by default for Opus 4.5. Configuration of thinking mode moved to `/config`. The `/permissions` command gained search, opened with the `/` keyboard shortcut, for filtering rules by tool name. The `/doctor` command began showing the reason the autoupdater is disabled.